**Election talk in team sessions with Claude**

During a campaign season, an operations lead at a media agency wonders which way his designers lean and whether faith or politics comes up when they use Claude. He has analytics view access and considers adding that as a question to his monthly usage analysis.

That analysis is a smart report, a Claude Enterprise feature that examines how a team uses Claude. Political or religious views are one of its restricted topics. As a result, custom questions can't target them, and this holds for self-written questions and customized template questions alike. Any session that Claude identifies as involving such views is used only for aggregate analysis and receives no session summary. No role can turn these guardrails off. His report can still cover what the designers produce, what it costs at list price and where they hit friction.